**Q: Am I right that Claude's check of marketing decks is only a first pass? And does it do anything when regulators publish something new?**

Yes, it is a first pass. Anthropic's guide "The AI investment firm" describes Claude giving an investment firm's outbound decks and letters a first-pass check against the SEC Marketing Rule. For regulatory change, the guide has Claude map new regulatory releases to two things: the firm's compliance calendar and the policies that each release affects. Both tasks appear among the jobs the guide lists for middle-office compliance teams, as running a first pass on marketing materials and tracking regulatory change.